**A teammate deleted our confirmation code because none of our Claude Managed Agents tools use `always_ask`. They're all on `auto`. Safe cleanup?**

Put it back. A permission policy of `{"type": "auto"}` doesn't promise that tool calls go ahead without your client. When `auto` makes no determination about a call, the event arrives with `evaluated_permission` set to `"ask"` and the call waits for a decision, the same way a call under `always_ask` waits.

With that branch gone, nothing in your Python event loop answers such a call. The loop still has to spot `"ask"` and send a `user.tool_confirmation` event with a `result` of `"allow"` or `"deny"` through `client.beta.sessions.events.send`. For runs that nobody watches, the answer should be `"deny"`.